An infrastructure developer needs the requests for one Slack workspace to carry an extra beta flag. She also wants to know what to do if that flag stops working one day.

The `anthropic_beta_claude_tag_slack_workspace` resource in the Anthropic Terraform provider has an optional argument for this, `betas`, a List of String. Its values are sent in the `anthropic-beta` header. They come in addition to `experimental-claude-tag-2026-10-21`, which is always sent, and in addition to the provider's own `betas`, so she need not repeat those.

Changing only this list updates the resource in place. If the API stops accepting one of the values, the documented recovery is to correct the list and then run:

```shell
terraform apply -refresh=false
```